The ferry operator's databases, queues and networks all live in Terraform files, yet its Claude-powered timetable agent was set up by hand and changes whenever someone has a spare minute. The platform lead wants agent edits to pass through the same pull requests as everything else.

The Anthropic Terraform provider fits this need. It describes Claude Platform resources as code, and it covers two families: organization resources, and Claude Managed Agents resources such as agents and the environments where their tools run. A proposed edit gets reviewed, `terraform plan` previews it, and `terraform apply` carries it out, which is the routine the ferry team already follows.

The provider is in beta, so its resource types and their arguments can still change. Managed Agents resources also require an organization with access to Claude Managed Agents.